**`.claude/hooks/redact-secrets.sh` in Claude Code**

`redact-secrets.sh` is an example PreToolUse hook script, meaning code that Claude Code runs before a tool call. Registered under `PreToolUse` with the matcher `Bash`, it looks for live-looking `sk_live_` keys in the pending command and replaces them with `REDACTED` before anything executes. It requires `jq` and must be made executable with `chmod +x`. Because it returns `ask`, the user approves the rewritten command.

```bash
#!/bin/bash
jq 'if (.tool_input.command // "" | test("sk_live_\\w+")) then {
  hookSpecificOutput: {
    hookEventName: "PreToolUse",
    permissionDecision: "ask",
    permissionDecisionReason: "Replaced a live key with a placeholder",
    updatedInput: (.tool_input | .command |= gsub("sk_live_\\w+"; "REDACTED"))
  }
} else empty end'
```